The k12-check-for-understanding skill in Anthropic's k12-teacher-skills repository includes a plain-language rule for its closing step, when Claude hands a teacher a formative math check and guide. Claude is never to mention formats, file names, templates, how the documents were made, or the verification and what it changed. The skill's example of the right wording is "Here's the check and a guide for reading the responses," and its example of the wrong wording is "I've written two HTML files."